**Q: What commands remove the standard Claude Desktop package on Windows when I'm replacing it with the same-version offline package?**

For Claude Desktop on third-party (3P), there are two routes. From the system account, run `Uninstall-Claude.ps1`, one of Anthropic's Intune scripts. Otherwise, run these two commands in order:

```powershell
Get-AppxProvisionedPackage -Online | Where-Object DisplayName -eq 'Claude' | Remove-AppxProvisionedPackage -Online
Remove-AppxPackage -Package <PackageFullName> -AllUsers
```

Fill in `<PackageFullName>` with the value that `Get-AppxPackage -AllUsers -Name Claude` listed. Get to this point only after you have checked where each user's data is, had users quit the app, and backed up their data, and only when `Get-Process -Name claude -ErrorAction SilentlyContinue` lists nothing. After removal, nobody may sign in, sign out, or restart until the offline package is provisioned.